Running an agent in Claude Managed Agents means creating an Agent config once, starting a Session for each run and reading the Events that the session streams back. A developer might wonder whether each part has its own beta switch, given that the product is in beta. They share one. Agents, Sessions and Events, together with Environments, Session Resources and Session Threads, are all enabled by the beta header `managed-agents-2026-04-01`.